**Can I pre-authorize Claude for something costly only while a certain mode is on, without rewriting the system prompt each time it toggles?**

Yes. On models that support mid-conversation system messages, such as `claude-opus-5-6`, a session-level mode can grant standing consent to an expensive capability through a `"role": "system"` entry appended to `messages`. Launching multiagent workflows automatically is one such capability.

The pattern has three parts. Send a system message that grants the permission when the mode starts. Add a short refresher every several turns while it stays active. Post an exit notice when the mode is switched off. Each message goes at the end of the Messages API history, so the top-level `system` field and the cached prefix remain unchanged.